**Q: We keep everything in Confluence and Google Drive. Will Claude Tag search those as soon as I mention it in Slack, or is there setup first?**

The Slack channel needs a connection first. Claude Tag searches those tools through a "Knowledge and docs" connection, the type that covers Google Drive, Notion and Confluence, and it is required for searching the docs where your answers live. To see whether the channel already has it, post `@Claude what can you access from this channel?`. An admin can add a connection that is missing. The exception is an answer drawn only from the channel's history, which Claude can give with no connection at all.